**The "command: expected string" error for MCP servers**

An MCP (Model Context Protocol) server entry that gave a `url` and left out `type` used to make Claude Code report "command: expected string", a misleading message that named `command` instead of the missing field. Claude Code 2.1.202, released July 6, 2026, replaced it with a clearer error for this case. The new message suggested adding `"type": "http"` to the server config.